`ListComplianceActivities`, the Claude Platform on AWS IAM action for reading the Compliance API's Activity Feed (the organization-wide audit log), is account-scoped. A statement for it should use `Resource: "*"`, since naming a workspace ARN has no effect. The action is also included in managed policies that contain the `List*` wildcard.